**Who decides what in `/matter-update`: a briefing for counsel**

The `/matter-update` skill, part of Anthropic's litigation-legal plugin for in-house litigation counsel, adds dated events to a matter's history file (`history.md`) and updates the matter's row in the portfolio log (`_log.yaml`). The skill names three things it does not do, and each one leaves a responsibility with the user.

**It does not make the reserve or disclosure call.** Whether a new development warrants a reserve or a disclosure is the user's decision. The skill surfaces the issue, in words such as "this might push materiality — want to reclassify?", and the user answers. Claude does have a duty after that answer. If the user moves the `materiality` field to `reserved` or `disclosed`, and the matter had not previously carried a reserve or disclosure, the skill tells Claude to flag the event as one that requires finance / audit-committee notification, applying the materiality thresholds in `~/.claude/plugins/config/claude-for-legal/litigation-legal/CLAUDE.md`.

**It does not change the log silently.** Every field change is displayed before it is written. Claude is to present the proposed history entry together with the YAML diff and ask, "Here's what I'll append and update. Good to commit?" That review is the user's chance to catch an error before it reaches either file.

**It does not rewrite history.** Past entries in `history.md` are not edited. When an earlier entry turns out to be wrong, the correction takes the form of a new entry that references the prior one and corrects it, so both the original and the fix remain in the file.